**Memo to the launch team: what a passing connector sign-up test does and doesn't give us**

Engineering has finished the test-server run of sign-up from our Claude connector. It depends on signing in with Claude, which is in beta and might not be suitable for production use, so plan announcements with that in mind.

**What passed.** The tester signed in with a Claude account, saw Claude's approval page, completed our sign-up steps, allowed access on our permission screen, and returned to Claude with the connector connected. We have no optional **Continue with Claude** page of our own; if we did, it would have come before the sign-in. Our privacy policy and terms were displayed before the account was created, and the tester removed the custom connector used for the run.

**What is still off.** People adding our connector don't yet see Claude's dialog box offering **Continue with Claude**. A successful test-server run doesn't switch it on. We still have to test with our listing and ask Anthropic to turn it on.

**A gap that we close ourselves.** Some users begin on our website and not in Claude. Signing in to our product, even through our Claude sign-in button, doesn't add our connector to their Claude account. The recommended remedy is a **Connect to Claude** button on the page that follows sign-in. It links to our listing URL in Claude's directory, which follows this pattern:

```text
https://claude.ai/directory/connectors/SLUG
```

The web team should replace `SLUG` with our listing's slug.